**What does a thinking token estimate look like on the wire?**

*I've written my own SSE parser for the Claude API and I'm adding the beta `thinking-token-count-2026-05-13` header. Should I listen for a new event type?*

The estimate uses an existing event type. It comes inside a `content_block_delta` event whose delta has type `thinking_delta`, with an added `estimated_tokens` field:

```sse
event: content_block_delta
data: {"type":"content_block_delta","index":0,"delta":{"type":"thinking_delta","thinking":"","estimated_tokens":150}}
```

Here the block at index 0 reports roughly 150 reasoning tokens since the last estimate, while its `thinking` string is empty. Have your parser read `estimated_tokens` before it discards any delta for having no text. The field can also be `null`, which means that the event carries no estimate. This streamed count is in beta.